TAMKO Building Products CEO David Humphreys, whose company makes asphalt roofing shingles and rolled Claude out company-wide, advised other CEOs to train people, build their trust, and teach Claude the specifics of their business. His reasoning, given in an interview with Anthropic, was that this is the point when Claude "stops being a lookup tool and starts telling you how to run."